An internal admin dashboard needs a dropdown that shows which models are offered on Amazon Bedrock. The developer has installed Anthropic's TypeScript package for Bedrock and pasted in Anthropic's example for listing available models, but the example depends on a package that isn't there.

Those listing examples rely on AWS's own Bedrock client, which is an additional install alongside the Anthropic SDK. In TypeScript the command is `npm install @aws-sdk/client-bedrock`. Other languages have their own equivalents:

- C#: `dotnet add package AWSSDK.Bedrock`
- Go: `go get github.com/aws/aws-sdk-go-v2/service/bedrock`
- Java: add `software.amazon.awssdk:bedrock` to the build
- Ruby: add `gem "aws-sdk-bedrock"` to the `Gemfile`

In Ruby, `aws-sdk-bedrock` is a different gem from `aws-sdk-bedrockruntime`, which belongs to the base install for calling Claude on the `bedrock-runtime` endpoint.